Before a rebrand, Gabriel, an Owner on a Claude Team plan, wants every public link to his company's Claude Code pages to go dark for two weeks. He has started a spreadsheet of links and plans to ask each author to make their page private, then public again afterwards.

The spreadsheet is unnecessary. The pages are artifacts, interactive pages that Claude Code publishes to claude.ai, and on Team and Enterprise plans their public links depend on the **External sharing** setting, located under the **Artifacts** toggle in **Organization settings > Artifacts**. Turning **External sharing** off blocks access through existing public links without changing each artifact's audience. When Gabriel re-enables it, access through those links resumes. Because the audiences are left as they were, any artifact that was public becomes reachable through its link again once the setting is back on.